**The Inventory tab**

The Inventory tab of Plugins & skills in Claude Organization settings (the Plugins page in the Library group layout) is where those who manage a Team or Enterprise organization's plugins review plugins and skills, set availability and add their own plugins. One table holds everything: items the organization uploaded or syncs from a marketplace, plugins from Anthropic's catalogs, which are Anthropic's default marketplaces, and items members created for themselves or shared.